**How to Set Up and Control Web Search on the Anthropic API**

These steps follow Anthropic's May 7, 2025 announcement of the web search tool, which launched for Claude 3.7 Sonnet, the upgraded Claude 3.5 Sonnet, and Claude 3.5 Haiku.

**1. Check the organization-level setting.** Administrators can allow or prohibit web search use at the organization level. This is one of three admin settings that Anthropic offers for the tool.

**2. Decide which domains are in scope.** The other two admin settings work on domains. A domain allow list specifies which domains Claude can search and retrieve information from, so results come only from approved sources. A domain block list prevents Claude from accessing certain domains that may contain sensitive, competitive, or inappropriate content for the organization.

**3. Enable the tool in the request.** Turn on the web search tool when sending a request to the Messages API. There is no web search infrastructure for the developer to manage.

**4. Adjust `max_uses`.** Claude can operate agentically with this tool, running multiple progressive searches in which earlier results inform later queries. Anthropic describes this as a way to do light research and produce a more comprehensive answer. The `max_uses` parameter is the developer's control over that multiple-search behavior. Claude may also refine its queries behind the scenes to deliver a more accurate response.

**5. Add web fetch when the task involves a specific page.** In an update dated September 10, 2025, Anthropic said the web fetch tool could be added to requests as well. With that tool, Claude fetches and analyzes content from any webpage URL.